**Q: When and how does Claude kick off the detector-proposal step in the fraud-detection skill?**

`PROPOSE-DETECTORS.md`, part of the fraud-detection skill in anthropics/healthcare, tells Claude to run the step after step 5 of the skill's `SKILL.md`, at the point where `$FRAUD_OUT_DIR/referrals.final.json` exists. Claude calls the Workflow tool with a script path and a set of arguments:

```
scriptPath: ${CLAUDE_PLUGIN_ROOT}/skills/fraud-detection/workflows/propose-detectors.js
args: { corpusDb, quarter, lob, pluginRoot, dataRoot, outDir: $FRAUD_OUT_DIR }
```

The script, `propose-detectors.js`, sits in the skill's `workflows` folder under the plugin root. The `outDir` argument is set to `$FRAUD_OUT_DIR`, the directory that holds the final referrals file from the sweep.